**`speed` and `fallbacks` in your own retry**

`speed: "fast"` is the fast mode setting on a Claude request. Delete it from your own retry after a refusal unless you have fast mode on the fallback model. `fallbacks`, the field that lets other models take over a declined request, must be removed when the retry sends a credit token. More generally, a retry that redeems fallback credit may alter only what the rules on fields that must match allow.